**Organization settings > Artifacts: the Claude Docs switch**

Organization settings > Artifacts is where Owners and Primary Owners on Team and Enterprise plans turn Claude Docs on or off for their organization. Enterprise owners have a further control, since they can limit Claude Docs to specific groups with custom roles. The feature is on by default. On Enterprise plans it turns on by default on October 15, 2026, and owners can enable it in the same place before that date.